A newly hired litigation counsel at a hospital supply distributor is handed nine drafted emails to outside law firms and asked to look them over. He wants to know what he should be looking for.

Each draft from the `/oc-status` skill, in the litigation-legal plugin of Anthropic's claude-for-legal repository, ends with a closing note called the send gate. It labels the email a draft for attorney review and lists the checks:

> This is a draft status email for attorney review before sending to outside counsel. Check for privileged content you did not intend to share outside the engagement circle, factual accuracy, tone, and budget posture.

That gives him four checks per email: privileged content not meant to leave the engagement circle, whether the facts are right, whether the tone fits, and the budget posture. The note itself is stripped before the email goes out.